An IT administrator at a logistics company has been asked a simple question by her manager: who belongs to the company's organization right now? She wants to get the answer with one request instead of asking around.

The Claude API's Compliance API has an endpoint for this, called "List organization users". It lists the current user members of an organization, which matches her question about present membership.

The request uses the GET method on this path:

```
GET /v1/compliance/organizations/{org_uuid}/users
```

The part in braces, `org_uuid`, is a path parameter that identifies which organization to look at. She replaces `{org_uuid}` with the identifier of her own organization and sends the request. The endpoint then lists the users who are currently members of that organization.